CMEK (customer-managed encryption keys) lets an organization supply its own key, such as one created in AWS KMS, to protect its Claude data. How far the key reaches depends on the product. Claude Platform works at the workspace level: an administrator attaches the key to an individual workspace. Claude Enterprise works at the organization level: CMEK applies to the whole organization, and only one key can be added. Either step is permanent, since the key can't later be removed or replaced.